Moving an Amazon Bedrock application to Claude Opus 5.6 can require switching endpoints, so feature support needs a check beforehand. Token counting is one example of a feature to verify. The switch is needed when the application uses `bedrock-mantle` and that endpoint's supported models don't include Claude Opus 5.6. In that case the endpoint to call is `bedrock-runtime`, where the model ID is `global.anthropic.claude-opus-5-6`.